**Q: Building a paint-color matcher on the Claude API. The plan is JSON with a color code plus a free-form "notes" string. Does returning JSON count as an output limit?**

The color code fits the guardrail, and the notes string doesn't. For a non-promptable offering (one whose product enforces limits on what end customers send or see), use structured outputs to have Claude return values that your code looks up, such as product IDs or your color codes. Customers then see your own data instead of free text. An open text field in the schema isn't a limit, so drop the notes string.

If you use a customer-managed key, check what it turns off or changes, because that includes structured outputs with some models.